Domain knowledge is split across two files in the `code-quality` example of Anthropic's create-cowork-plugin skill (knowledge-work-plugins repository). Core rules and import order stay in the body of `SKILL.md`, while the full style rules by language are kept in a separate file that the skill links like this:

```markdown
## Additional Resources

- **`references/style-rules.md`** — complete style rules by language
```

The frontmatter carries a `version` under `metadata`, and the description starts with "This skill should be used when the user asks about...". The skill built this way is `coding-standards`.